**Tried to change my spend limit from Claude Code and got "Could not update your spend limit:" followed by some explanation. What now?**

The server rejected the spend limit change you made, and the text after the colon is its reason:

```text
Could not update your spend limit: <reason from the server>
```

Read that reason and choose a limit that satisfies it, such as a lower amount, then submit the change again. If the change keeps failing in Claude Code, make it from your claude.ai billing settings in the browser instead.